Stripe's internal distribution mechanism for Claude Code places the coding assistant on every engineer's laptop and development box before the engineer asks for it. According to Anthropic's customer case study, each installation comes pre-configured with the rules, the tokens and the authentication. Scott MacVicar, who leads Stripe's developer infrastructure team, said: "It just works out of the box so no one has to go make an account or read all the configurations."